**Just confirming: the alts brief flags an upcoming capital call, but I still fund it myself on the platform, right?**

Right. The alts-brief skill in Anthropic's Claude for Financial Advisors plugin never initiates a transaction. It can flag the cash a household needs for capital calls (a fund's requests for committed money), but it does not fund them, and it does not start subscriptions or redemptions either. All three go through the advisor's normal workflow on their alternative-investments platform, for example CAIS or iCapital. The skill's output is a meeting-ready prep document.